**Third response in the chain gave me nothing to resume from. Is the token I already used for the second request dead?**

Not necessarily. The Resumable Messages beta on the Claude API lets you fall back to an earlier resuming request when the turn is unfinished and no newer resumption token is usable. Send that earlier request once more, with the token and the blocks it carried originally, and throw away every response that came after it.

Two limits apply. The retry works only while that earlier token is unexpired. Server tools can also execute again, so a server tool call from a discarded response may be repeated. Once the token has expired, you can start the turn again or ask Claude to continue with a new `user` message.